`runner.All()` is what you range over to drive the session tool runner, the Go SDK helper from `client.Beta.Sessions.Events.NewToolRunner` that executes custom tools for Claude Managed Agents. The second value of each iteration is an error. One that matches `anthropic.ErrSessionTerminated` under `errors.Is` is ignored, and every other non-nil error counts as a failure.

```go
for _, err := range runner.All() {
    if err != nil && !errors.Is(err, anthropic.ErrSessionTerminated) {
        panic(err)
    }
}
```